**Why a checkbox in the Claude Docs comment box remembers its state**

A person commenting in Claude Docs may notice a checkbox ahead of the send button that's already ticked the first time. If they untick it, it remains unticked for their next comment in that doc, and if they tick it again, it stays ticked. The state follows whatever the user last chose in that doc. It shows up in docs where Claude is available, and its label is "Send to Claude."